The phrase "waits on you" has a precise meaning for async tools in Claude Managed Agents (beta), the feature that lets an agent continue while tool calls run. It applies to a tool call for as long as that call needs a confirmation or a result from your application. In a self-hosted sandbox, it also covers a call that needs one from your worker. Your client has to answer such a call when its event arrives.